**Q: I was planning one big AskUserQuestion call for my plugin's onboarding command, with six questions and about seven choices on a couple of them. That should all fit in a single call, shouldn't it?**

It won't, according to the command-development skill in the plugin-dev plugin (`anthropics/claude-plugins-official`). A single call to AskUserQuestion, the tool a Claude Code slash command uses to prompt the user, can ask 1 to 4 questions. Each question should offer 2 to 4 options, not more. Six questions exceed the per-call limit, so they need more than one call, and the seven-choice questions need to come down to four options or fewer. The skill suggests grouping related options. Users also get an automatic "Other" choice for custom input, so you don't need to list every possibility.